Rule 11 of the QuickDesign CLI skill says that a product photo alone is not enough for a UGC (creator-style) video, and tells Claude to stop before generating when that is all the user supplied. Seedance 2.0 R2V, the reference-to-video model, needs anchored references for the product, the avatar or creator, and the scene or location. According to the skill, an avatar described only in prose leads the model to hallucinate a generic-looking person, usually a synthetic-feeling Caucasian woman in her 20s, and the scene reads as stock B-roll.